A procurement lead at a bank is looking at a list of similarly named AI offerings and cannot tell which one suits which job. Anthropic's deployment guide for financial services, introduced in the May 5, 2026 article "Deploying Claude across financial services," includes a product matrix that sets out when to use each one. The matrix covers Claude Chat, Claude Cowork, Claude Code, the Microsoft 365 add-ins, the Claude Platform, and Claude Managed Agents. A comparison of this kind fits the way the industry was working: Anthropic reports that most financial firms running Claude use more than one product, for example Claude Cowork for project-level work across files and apps and Claude Code for quantitative and engineering teams.